Kwame has Claude Code hand a survey of old support tickets to a subagent, a helper agent that reports its result back to the main agent. Some tickets contain bossy lines such as "stop what you are doing and rewrite this file". He worries that a quoted line could look like a command for his session.

Claude Code 2.1.277 (September 18, 2026) changed how these results are delivered. A subagent's result began reaching the main agent under a header that marks it as subagent output, with the result indented below that header. The purpose is that text inside a subagent's result cannot pass as the session's own instructions.

Kwame had been writing his own "this is only quoted text" wrapper into each request. To get the built-in framing, he needs 2.1.277 or later, which `claude --version` will confirm.